# Worked example: a Claude Code skill that checks Bash commands

A team wants a validation script to run before Bash tool calls, but only once someone starts a particular kind of work. Claude Code allows hooks in a skill's YAML frontmatter, written in the same configuration format as hooks in settings files, so the check can travel with the skill:

```yaml
---
name: secure-operations
description: Perform operations with security checks
hooks:
  PreToolUse:
    - matcher: "Bash"
      hooks:
        - type: command
          command: '"${CLAUDE_PROJECT_DIR}"/scripts/security-check.sh'
---
```

`PreToolUse` is the event, `"Bash"` is the matcher, and the handler is a command hook that runs `scripts/security-check.sh` from the directory the session started in. The double quotes around `${CLAUDE_PROJECT_DIR}` follow the rule for shell-form commands, where each placeholder gets wrapped in them.

Here is how the hook behaves over one session:

1. The session starts and Claude uses Bash. The script doesn't run, because nobody has invoked `secure-operations`.
2. You invoke the skill, or Claude does. Bash calls now match the hook, and the script runs before them.
3. You run `/clear`. Leaving the conversation removes the skill's hooks. `/resume` does the same, and so does exiting Claude Code.

To drop a skill hook sooner than step 3, use the `once` field.

If `secure-operations` is a project skill, its frontmatter hooks fall under the workspace trust rule that governs hooks in settings files. That means the script can execute under `-p` even in a folder you haven't trusted.